In a fundraising assistant for charities, a user asks Claude to build a donations spreadsheet, then asks for the total raised. The developer notices that the second request can't find the spreadsheet made a moment earlier.

The follow-up needs to run in the same container, the code execution environment where Agent Skills (folders of instructions, scripts and resources) do their work. The Claude Messages API reuses a container when the request names its ID. The ID from the previous response goes in the `container` parameter beside the Skills list, and the code execution tool is included again. In the Anthropic Python SDK, `response1` is the first reply and `messages` is the conversation including the new question:

```python
response2 = client.messages.create(
    model="claude-opus-5-6",
    max_tokens=4096,
    container={
        "id": response1.container.id,
        "skills": [{"type": "anthropic", "skill_id": "xlsx", "version": "latest"}],
    },
    messages=messages,
    tools=[{"type": "code_execution_20250825", "name": "code_execution"}],
)
```

Here `xlsx` is Anthropic's pre-built Excel Skill, listed in both requests.